Cost of debt, as defined in Task 3 (Valuation Analysis) of the initiating-coverage skill in Anthropic's anthropics/financial-services repository, is the company's current borrowing rate or the implied yield on its bonds. Private companies are handled with a separate formula, where the credit spread is based on rating:

```
Cost of Debt = Risk-Free Rate + Credit Spread (based on rating)
```

The after-tax cost of debt is the pre-tax cost multiplied by (1 - tax rate).